**Uploaded assets in Claude designs and docs**

Uploaded assets are the design files, brand guidelines, screenshots, and other materials that users add when creating Claude designs and docs. On Team and Enterprise plans, they're stored persistently and follow the same data retention and deletion policies as other Anthropic products for organizations. Data residency requirements aren't currently supported by Claude Design.